The founder of a small design studio does all the selling himself and keeps his leads in HubSpot. Before adding a tool to Claude, he writes down his recurring chores and wants to check how many of them it handles.

The HubSpot Sales plugin for Claude, listed in the Claude plugin marketplace, names seven HubSpot sales workflows:

1. Contact import
2. Call prep
3. Daily brief
4. Follow-up drafting
5. Call logging
6. Contact lookup
7. Pipeline overview

These workflows come as skills that the plugin adds to Claude, meant to cover the full sales day. He can compare his chores with the seven directly. Finding a client's record matches contact lookup, writing to a prospect after a meeting matches follow-up drafting, and checking where all his open deals stand matches pipeline overview.